**Which models a Claude Code version number unlocks**

A Claude Code install at v2.1.284 or later meets the minimum for Sonnet 5.5, and v2.1.280 is the threshold for Opus 5.5. Going further back, v2.1.219 is where Opus 5 becomes usable, v2.1.197 covers Sonnet 5, v2.1.154 covers Opus 4.8, and v2.1.111 covers Opus 4.7. A version below a model's threshold sends a thinking configuration the model doesn't accept, so the request fails with `"thinking.type.enabled" is not supported for this model`.